Moving a Claude Managed Agents workload from a cloud environment to a self-hosted one does not change how sessions request memory stores or the limit of 8 per session. What needs checking is the setup around it: a Python, TypeScript or Go SDK worker has to serve the session, and neither Claude Platform on AWS nor Claude Models on Google Cloud (Anthropic managed) offers self-hosted memory stores. The stores are still listed at session create:

```python
resources=[{"type": "memory_store", "memory_store_id": ..., "access": ...}]
```